**Q: I'm staring at the EFS terms in the Verification Portal, but all we want is the data retention exemption. How do I exit without losing my answers?**

On Claude Platform, click **Finish without terms**. If you don't see that button, click **Cancel**. Either one preserves the use that you marked, so eligible organizations set to **Internal use** still get the exemption, which lets an organization with Legacy zero data retention use supported Covered Models (models that require data retention) under it.

One limitation: neither button creates a new organization, so a new one that you picked during setup won't be made this way. Skipping isn't final. You can accept the terms for Enterprise Frontier Safeguards (EFS, in beta) later.